Invezgo, the Claude marketplace connector for Indonesia Stock Exchange (IDX) data, includes three analysis features that its listing groups together: a stock screener, price seasonality and technical indicator charts. They apply to Indonesian stocks and sit alongside the connector's other market data, such as price charts, broker summary, foreign flow, shareholder composition and fundamentals.